**We haven't chosen where to host our Claude workload yet. I assumed `eager_input_streaming` only works on Anthropic's own API. Is that right?**

That assumption is wrong. The `eager_input_streaming` field turns on fine-grained tool streaming, which sends a tool's input as Claude generates it with no server-side buffering or JSON validation. The feature is offered through the Messages API on seven platforms:

- Claude API
- Amazon Bedrock
- Amazon Bedrock (bedrock-runtime)
- Claude Platform on AWS
- Claude Models on Google Cloud (Anthropic managed)
- Claude Models on Google Cloud (Google managed)
- Microsoft Foundry

On each of them, the Messages API status is Available and covers all models. Among these seven, this feature doesn't have to drive your hosting decision.